Someone pasting patient details into a Slack channel is a risk that configuration alone doesn't remove. For that reason, a healthcare organization teaches all workspace members to keep patient information out of three places: public channels, channels Claude has joined, and tools connected to Claude. Data loss prevention tooling pointed at the approved channels catches the slips that happen anyway. Both measures fill a gap left by the settings of Claude Tag, Anthropic's Claude app for Slack, which only control which channels and tools Claude reaches.